**Q: Chat, Cowork, Code. Which do I pick?**

The Claude desktop app has these three modes because they suit different shapes of work. Chat is for thinking with Claude: quick exchanges, brainstorming and exploratory dialogue. Cowork is for delegating to Claude, when you want it to reach across many tools, sustain work over time and produce finished outputs. Code, meaning Claude Code, is for building software with Claude. Most knowledge workers will live in Chat and Cowork, and they will use those two for very different things.